**`GetString()` on a union's `Type` gives way to `Value()` in C#**

`block.Type.GetString()` was the v12 way to read a content block's type in the Anthropic C# SDK. Version 13, for Claude API version `2026-10-21`, offers two readers on a union's `Type`. `Value()` yields the enum member, and `Raw()` yields the string, including a string that has no matching enum member in the installed SDK version.

```csharp
// v12
if (block.Type.GetString() == "tool_use") { }

// v13
if (block.Type.Value() == ContentBlockType.ToolUse) { }
```